**My schema has a `unit` string whose description reads "must be celsius or fahrenheit", on a tool named `do_it`. Good enough?**

Two fixes will improve it. Express the fixed set of values with `enum` rather than prose alone:

```json
"unit": {
  "type": "string",
  "enum": ["celsius", "fahrenheit"],
  "description": "Temperature unit"
}
```

Then rename the tool. Claude API tool names should be clear and descriptive, like `get_weather`, `search_database` or `send_email`, and `do_it` says nothing about the job. Keep a description on `unit`, as shown, and add one to every other property in the `input_schema` too. Any parameter with a closed list of allowed values should get the same `enum` treatment.